A platform engineer at a game studio builds the standard developer image. It routes Claude Code through the studio's LLM gateway and sets `CLAUDE_CODE_DISABLE_NONESSENTIAL_TRAFFIC`. Developers on fresh machines now complain that they can't speed up replies while debugging: `/fast` says "Fast mode is currently unavailable."

With that variable set, Claude Code skips the check that tells it whether the organization may use fast mode, the faster and more expensive per-token configuration for supported models. New machines have no cached success to fall back on. One more variable fixes it:

```bash
export CLAUDE_CODE_SKIP_FAST_MODE_NETWORK_ERRORS=1
```

The same fix applies when `ANTHROPIC_BASE_URL` points at a gateway and `ANTHROPIC_API_KEY` is a gateway-issued key that isn't in Anthropic API key format. The variable changes only the client-side check. If the organization really has fast mode disabled, the API's rejection makes Claude Code retry at standard speed and turn fast mode off.